**How to try the `merchant_agent_sdk` console**

These steps run the merchant agent from Anthropic's anthropics/commerce-agents repository on the Claude Agent SDK, against its mock store.

1. **Install.** Run `scripts/install.sh`, which installs the package with its dependencies. The `claude-agent-sdk` dependency bundles the CLI that it starts.

2. **Provide credentials.** Either set `ANTHROPIC_API_KEY` or rely on a Claude Code installation that is already authenticated.

3. **Start the console.** The first command opens a chat with the mock store, and the second sends one message:

```bash
python merchant-agent/runtime-agent-sdk/main.py                        # chat with the mock store
python merchant-agent/runtime-agent-sdk/main.py --once "how did last week go"
```

4. **Read the output.** The console shows the reply, each presentation payload as JSON, the tools called and the cost.

5. **Approve or decline changes.** The agent stages a merchant write until a person approves it. In interactive mode the console is the approval host, so after each turn it asks `y/N` for every change that turn staged. The `apply_change` tool succeeds only for a change approved at that prompt. With `--no-host-approval`, which sets `require_host_approval=False`, an approval typed into the chat applies the change instead. A `--once` run has no prompt to ask on, so anything it stages remains staged.

6. **Run the tests.** This step needs no credentials, because the suite calls the registered tools in-process with a scripted client:

```bash
pytest merchant-agent/runtime-agent-sdk/tests
```

The suite also compares the registered tool surface with `merchant_agent.tools.registry` and the analysis subagent's tools with `ANALYSIS_READ_TOOLS`, which keeps the package from drifting behind the core.